Freezing the chat window while old messages are summarized annoys the dispatchers who use a courier company's routing assistant. The developer would rather let the conversation continue but fears losing whatever arrives in the meantime.

On-demand compaction, a Claude API beta (header `compact-2026-09-04`), allows this. The returned `compaction` block summarizes only the messages in the compaction request. Turns taken after that request was sent go behind the block unchanged, and the API hands every later message to Claude as is. Compaction in the background builds on this behavior.

A reply that landed during summarization creates two consecutive `assistant` messages, which is fine because the block is still first:

```json
[
  {"role": "assistant", "content": [{"type": "compaction", "content": "Summary of the conversation: ...", "signature": "EuYBCkQY..."}]},
  {"role": "assistant", "content": "Send van 4 to the north depot."},
  {"role": "user", "content": "And van 7?"}
]
```